# Worked example: migrating every handler with `/batch` in Claude Code

A developer has a large service whose handlers must all move to new response helpers. The change is mechanical and spans many files, which is the case the Claude Code `/batch` command is built for.

**Preparation.** The project's tests read `.env` and a development credentials file, both gitignored. `/batch` gives each unit of work its own worktree, a fresh git checkout in which gitignored files are missing. The developer therefore adds a `.worktreeinclude` file at the repo root, which uses the same syntax as `.gitignore`:

```text
.env
config/dev-credentials.json
```

Claude Code copies listed files into every worktree it creates. The developer leaves `node_modules` off the list, because each worktree would receive a full copy of it.

**The command.** In a session, the developer types:

```text
/batch migrate every handler to the v2 response helpers
```

Claude Code divides the job into somewhere between 5 and 30 units and displays the plan. After the developer approves it, each unit works in its own worktree and either opens a PR or reports what happened.

**Other work that day.** The developer also has some background sessions going. Running this from the shell shows them on one screen:

```bash
claude agents
```

`claude agents` is still a research preview.

**Afterwards.** Some worktrees from subagents and background sessions remain on disk. The developer leaves them, since Claude Code can remove such leftovers automatically once their age exceeds `cleanupPeriodDays` and they hold no work.